A code reviewer is checking two C# desktop video apps, one built on Windows Forms and one on WPF. Both share a class that talks to the video library, and she notices that it offers no standard .NET way to release what it holds.

The Zoom plugin guide's production quality review, in Anthropic's knowledge-work-plugins repository, finds the same gap in the Zoom Video SDK samples. A missing `IDisposable` pattern in `ZoomSDKInterop.cs` is a medium-severity issue in both the WinForms and WPF samples. For WinForms the guide recommends adding a `~ZoomSDKInterop()` destructor, shown within a full `IDisposable` implementation, and it prescribes the same fix for WPF. The WinForms sample has a related low-severity issue about null checking after `Cleanup`: the guide recommends adding a `_sdkManager != null` check before events.